**Moving bytes in and out of the Claude Files API with C#**

File data crosses the boundary of the Anthropic C# SDK in two directions, and each direction has its own type. Both operations are methods on `client.Files`, with Files API types such as `FileUploadParams` found in `Anthropic.Models.Files`. The Files API is out of beta, and using `client.Files` without a beta header requires SDK 12.41.0 or later.

On the way in, the carrier is `BinaryContent`. The SDK defines implicit conversions to it from `Stream` and from `byte[]`, so either kind of value is accepted where a `BinaryContent` is expected. When you want to choose the file name and content type, you construct the object yourself and fill three properties:

```csharp
var content = new BinaryContent
{
    Stream = File.OpenRead("doc.pdf"),
    FileName = "doc.pdf",
    ContentType = new("application/pdf"),
};
```

On the way out, `client.Files.Download` takes a file ID and returns an `HttpResponse`. Two methods read its body. `ReadAsString()` gives the content as a string, and `ReadAsStream()` gives a stream that can be copied elsewhere, such as to a local file:

```csharp
using System.IO;
using Anthropic;

AnthropicClient client = new();

using var download = await client.Files.Download("file_011CNha8iCJcU1wXNR6q4V8w");
await using Stream body = await download.ReadAsStream();
await using FileStream target = File.Create("output.csv");
await body.CopyToAsync(target);
```

In this listing the response is held with `using`, while the body stream and the target `FileStream` use `await using`. `CopyToAsync` then writes the downloaded bytes into `output.csv`.